**Q: Our firm wants to bring in Claude. Is there a recommended order, or do firms just switch it on for everyone?**

Anthropic's guide "Claude for the legal industry" describes a phased rollout. It says most successful Claude rollouts in legal organizations follow three phases, which Anthropic's recommended Claude Cowork adoption playbook maps out. First, the team lays the foundation for a pilot program. Second, it runs a pilot with a focused practice group. Third, it scales out to the rest of the legal department or firm. The guide names these phases Lay the foundation, Pilot and Scale, so firm-wide access comes last, after one practice group has tried Claude.